A keyboard-only developer is editing a four-line note in a Claude Code mod's pane, which has a button above the text field and another below it. He taps the Up arrow once too often and finds himself on the button above. That behavior is by design for a multi-line `Input`, the mod text field created by setting `rows` to 2 or more. In the terminal, the Up and Down keys first travel between the field's rows. At the edges they leave the field: from the first row they go to the control before it, and from the last row to the control after it. Controls are the `Button`, `Input` and `Select` elements, which Tab also moves between. The `rows` prop needs Claude Code v2.1.301 or later, and the VS Code extension shows a one-line field instead.